A property-management helpdesk on Claude Opus 5.5 stores chat history under the tenant's apartment number. When one tenant has two tickets open, turns from the plumbing chat appear in the parking chat, and failures show `kind=unrelated` / `pattern=foreign_prefix`.

The developer first hunts for a changed system prompt, but the cause lies elsewhere. Opus 5.5 has preserved thinking, in which each `thinking` block's signature records the conversation that produced it and the Claude API checks that record on replay. This pair of values means that a block came from another conversation. It is a session-keying bug and not a prefix edit (a change to something earlier in the same conversation).

The fix is to correct the key. Here he stores history per ticket, so each request replays only its own conversation's blocks.